**Once `triggerCostBasis` in TRES Finance comes back with `success: true`, the numbers are ready to download, aren't they?**

Not yet. A successful trigger starts the calculation, and it still has to finish. The tres-cost-basis skill in the TRES Finance plugin for Claude Code tells Claude to poll the `costBasisGetStatus` query about every 10 seconds afterwards. While the status is `IN_PROGRESS`, Claude is to show a brief wait message, and it must not present results or offer report downloads until the status is `DONE`. The skill says the calculation typically takes 10–60 seconds for small organizations but can take minutes for large ones.